Which install command suits a machine depends on its platform when setting up terminal access to the Claude API. A macOS user with Homebrew can run `brew install anthropics/tap/ant`. On Linux, inside Windows Subsystem for Linux (WSL), or on macOS as well, the command is `curl -fsSL https://platform.claude.com/install/ant.sh | sh`. Each of these installs the `ant` CLI, and `ant --version` verifies that the install worked.